# Code review: a bash script that prints federation rule IDs

The pull request below calls the Claude API's List Federation Rules endpoint and is meant to print every active rule's ID.

```bash
curl "https://api.anthropic.com/v1/organizations/federation_rules?limit=500&page=2" \
    -H 'anthropic-version: 2026-10-21' \
    -H "Authorization: Bearer $ANTHROPIC_API_KEY" | jq -r '.[].id'
```

**`limit=500` is out of range.** The parameter has a minimum of 1 and a maximum of 100, and it falls back to 20 when omitted. Use 100 to fetch the most rules per request.

**`page=2` treats the cursor as a number.** The `page` parameter expects the opaque string that an earlier response returned in `next_page`. Omit it on the first request, and stop once `next_page` is null.

**`.[].id` assumes a bare array.** The body is an object with `data`, the array of FederationRule objects, and `next_page`, a string or null. The filter should be `.data[].id`.

**Check what `$ANTHROPIC_API_KEY` holds.** The bearer form of the header is correct, but the value must be an OAuth access token with the `org:admin` scope. Admin API keys are not accepted.

**The `anthropic-version` line is fine.** That string header is optional here and can stay.

Suggested revision:

```bash
url=https://api.anthropic.com/v1/organizations/federation_rules
args=(-d limit=100)
while true; do
  resp=$(curl -s -G "$url" "${args[@]}" \
      -H 'anthropic-version: 2026-10-21' \
      -H "Authorization: Bearer $ANTHROPIC_API_KEY")
  jq -r '.data[].id' <<<"$resp"
  next=$(jq -r '.next_page // empty' <<<"$resp")
  [ -z "$next" ] && break
  args=(-d limit=100 --data-urlencode "page=$next")
done
```